Claude's Compliance API had beta coverage for the Microsoft 365 add-ins and for Claude Science, Anthropic said in an update dated August 26, 2026. The add-ins it listed were those for Excel, Word, PowerPoint, and Outlook. The same update gave a different status, generally available, to coverage for Claude Cowork (desktop, web, and mobile) and Claude Code (CLI and desktop).